**Promote versus roll back: two endpoints or one?**

*I'm writing a wrapper for the Claude Enterprise Plugins API with `promote()` and `rollback()` methods. What route does each one hit?*

Both methods can share one implementation. The served version, meaning the one members get, is changed with a single request, and only the ID differs:

```
POST /v1/organizations/plugins/{plugin_id}
{"served_version_id": "<version ID>"}
```

Pass the new build's ID to promote it, or an earlier version's ID to roll back. An Enterprise Admin API key with the `write:plugins` scope can send it.

Plan for the side effects. Each successful request sets the plugin's pin through the API again and cancels any wait. A pin means your later uploads are stored without being served, and a plugin cannot be unpinned.